# The Life of a Workflow Run in Claude Managed Agents

Claude Managed Agents (beta, header `managed-agents-2026-04-01`, on the Claude API, Claude Platform on AWS, and Claude Models on Google Cloud (Anthropic managed)) lets an agent write a **workflow**, a program that runs many agents and combines what they return. One execution of that program is a **workflow run**, which the server carries out in the background.

A run is in one of three states: running, idle, or ended. Idle means paused. When the agent starts a run, it begins as running. If the agent starts it after the session's budget has been reached, it begins as idle instead.

The budget also moves a run between the first two states. A running run that hits the session's budget pauses and becomes idle. Raising the budget, or removing it, returns the run to running. The exception is a run that an interrupt paused as well: a budget change alone doesn't restart that one.

Five things take a running run to ended:

1. The workflow completes.
2. The agent stops the run.
3. The run fails.
4. The run's lifetime passes.
5. The session is archived.

A run doesn't need to be running in order to end. An idle run can go straight to ended, for example when the agent stops it or the session is archived.

The word **open** covers running and idle together. A run is open from its `workflow_run.created` event until its `workflow_run.status_ended` event. A run paused at the budget is therefore still open, and a client that counts open runs keeps it in the count until the ending event arrives. One session can have several runs open at the same time.